**Conflation: how an eval harness misreports a model**

An eval harness is the code that surrounds the model call in an evaluation of an application built on the Claude API. It sets up each trial, sends the request, runs tools, invokes the grader and writes the results. Its characteristic failure is conflation, which happens when something the model did not cause is recorded in the same column as a real model result. An infrastructure error, a truncated response, a broken tool and a retry delay are all examples. Once they are mixed in, the eval blames or credits the model for the behavior of the plumbing.

Avoiding conflation starts with asking what the runner does in each of six situations:

- a request times out
- an API or rate-limit error persists after retries
- the output cannot be parsed
- the response is cut off at `max_tokens`
- a tool throws
- the grader itself fails

A runner that quietly scores any of these as 0, or as a pass, and blends them with real answers produces a contaminated headline score.

Attempts that never yielded a scorable output belong in a separate sidecar file, `errors.jsonl`, each labeled with a failure class: harness/serving error, timeout, or served-model mismatch. They stay out of `results.jsonl`.

Conflation also has a quieter form that produces no error at all. The scaffold is the set of tools, budgets, policies and templates that the model works within. When it lacks a tool, allows too few steps, gives up retrying early, or uses a template that drops context, an observer sees what looks like a capability gap in the model. Where practical, change the scaffold while keeping the model fixed, or swap the model under an unchanged scaffold, to learn which layer produced the result.